Every merge at Dmitri's logistics startup runs an automated pipeline, and he wants it to confirm that the team's MCP server still lists its tools and answers a call, with nobody clicking through a browser.

The MCP Inspector, a testing client for MCP servers, has a CLI mode for scripted checks such as CI and smoke tests. The `build-mcp-server` skill in Anthropic's mcp-server-dev plugin gives two commands:

```bash
npx @modelcontextprotocol/inspector --cli http://localhost:3000/mcp \
  --transport http --method tools/list

npx @modelcontextprotocol/inspector --cli http://localhost:3000/mcp \
  --transport http --method tools/call --tool-name search_items --tool-arg query=test
```

The first uses `--method tools/list` to list the server's tools. The second uses `--method tools/call` to invoke one tool, chosen with `--tool-name`, and passes an argument with `--tool-arg`. Here `search_items` is the example tool from the skill's scaffold, called with `query=test`, so Dmitri substitutes one of his own tool names and arguments.